After months of using a chatbot for lesson planning, a high school teacher has a long, unsorted list of quirks she has noticed. She would like a small set of underlying ideas to organize them around before she explains AI to her colleagues.

Claude Academy's course AI Capabilities and Limitations supplies such a set. It says that generative AI has four core properties:

1. Next Token Prediction
2. Knowledge
3. Working memory
4. Steerability

The course calls these machine properties, and they form its mental model of the machine. They are what the human competencies of the AI Fluency Framework (the 4Ds) respond to. The list applies specifically to generative AI, which the course separates from other forms of AI.